**Q: What headings does a README for a new agent in anthropics/agent-sdk-workshop need?**

The repository's agent README template, kept under `extend/_template`, begins with the agent's name as the title and a one-sentence description. Four sections follow, in this order:

```markdown
## The scenario
## How to run
## What to tinker with
## The edge case to watch
```

"The scenario" describes the mock data and the situation the agent is handling. "How to run" gives the `./workshop breakout <name>` command. "What to tinker with" suggests component changes, system prompt changes and test prompts to try. Last comes "The edge case to watch", which describes a scenario where the obvious move is the wrong one.